Every Monday morning, an agent at a gym franchise assembles a class-attendance digest through a scheduled deployment. The franchise is rolling self-hosted Claude Managed Agents back from 0.20.0 to an older release, and the developer has started copying the schedule details into a text file so that he can delete and later rebuild them.

The deletion isn't necessary. Scheduled deployments can be left exactly as they are during this rollback, unlike advisors or async tools, which need changes before the old release is redeployed.

There is a cost to plan for, though. Scheduled deployments don't run on the older release, and they stay inactive until the franchise upgrades again. The Monday digest will not appear during that period, so the developer tells the managers who read it to expect a gap until the next upgrade.